Dana, a sales representative, opens Claude one morning and sees "Proposal drafts" in a list she never added to. She wonders whether it is one shared space that her whole team edits, and whether she has to repeat the company's style rules each time she uses it.

It is a managed project. Her administrator listed it in the `managedProjects` key of Claude Desktop on third-party platforms (3P), which is available in version 20.10192.0 or later. Each user gets their own copy of such a project, on the device, under **Projects**.

Dana doesn't need to paste any rules. Claude gets the project's instructions in every task in the project, so she opens it and starts on her proposal. If she changes the name, description, or instructions of her copy, the administrator's later changes to the entry no longer reach it.